**I set `login_notice` on our Claude apps gateway. It shows in the browser, but some developers don't see it in their terminal. Why?**

Check their Claude Code version. The `login_notice` text from `gateway.yaml` appears in two places, under the heading `Notice from <gateway hostname>`: the gateway's verification page in the browser and the interactive sign-in screen in the terminal. Every gateway replica must run Claude Code v2.1.319 or later. The terminal screen has an extra requirement, which is v2.1.319 or later on the developer's own machine too. Have the affected developers update, and confirm that all of your replicas meet the same minimum.